**The `form` field of an MCP upload target**

The `form` field belongs to the experimental MCP File Uploads and Downloads extension (`io.modelcontextprotocol/files`). It goes in an upload target, the entry that a remote MCP server returns to tell Claude where to send a file. It is meant for storage that takes nothing but `multipart/form-data`. A target that uses `form` sets `method` to `"POST"` and lists no `Content-Type` header. The form's fields can hold the authorization and the staging place, so the URL doesn't have to carry them.